Onboarding new engineers and building developer tooling are typically the jobs of one function inside an engineering organization. As of its May 14, 2026 article on Claude Code in large codebases, Anthropic said that the people who wire up Claude Code's tooling and drive its adoption tended to sit under that function, which goes by the name developer experience or developer productivity.